# Design Note: Treating Claude Cowork Capabilities as Governance Decisions

Claude Cowork produces finished work when file access, connectors, skills, and code execution operate together, so the recommended approach is to go live with the full platform. As an enterprise deployment scales, additional capabilities should be evaluated as governance decisions and not only as feature toggles. Each has its own deciding question.

| Capability | What it does | What should drive the decision |
|---|---|---|
| Memory | Lets Cowork retain context across sessions | The level of persistent context that fits your data policies |
| Network egress | Controls what Cowork can reach when running code | Your network and data policies |
| Office agents (Claude across apps) | Lets Claude work across applications | Whether teams' workflows cross application boundaries |

**Web search is a separate control.** It lets Claude search the web in Chat and in Cowork, and network egress does not govern it. Owners turn it on or off in Organization settings > Capabilities. For users on a custom role, the role must grant it as well. A design that restricts egress therefore still needs an explicit decision about search.

**Groups carry the differences between teams.** Spend limits are set by group, and an org-wide setting determines which limit applies to someone who belongs to several groups. Above these, an org-level cap takes precedence over individual seat limits.

The plugin marketplace, where users find bundles of skills, connectors, and subagents, can also vary by team. Admins choose which plugins are listed, set distribution policies, and pre-approve plugins. Group-level overrides then adjust availability per team, with support for SCIM groups.